"Official MCP Registry" is a term whose use is limited by the Branding clause of the Registry's Terms of Service. It may appear only where it clearly refers to the Registry of Model Context Protocol (MCP) servers at https://registry.modelcontextprotocol.io/, currently in preview, and where it implies no affiliation, endorsement or sponsorship. "This data comes from the Official MCP Registry" is permitted. Three wordings are not permitted: "This is the website for the Official MCP Registry," "We're the premier destination to view Official MCP Registry data," and "We've partnered with the Official MCP Registry to provide this data."